Claude Fable 5 changed incident triage at Cognition, the maker of Devin, by pinning down the root cause and saying what it didn't know. Silas Alberti, Cognition's SVP of Research, said this is what actually rebuilds trust. Models before Claude Fable 5 tended to stay at the surface of the logs instead of digging for the relevant line, and in Alberti's words they would "confidently claim the first plausible thing they discover and then stop." Engineers had learned to tune them out.